Chrome DevTools MCP, a plugin in the Claude marketplace for controlling and inspecting a live Chrome browser from a coding agent, provides 29 tools. According to its listing, those tools span four areas: browser automation, performance profiling, network analysis and debugging. Filling a form is one of the browser interactions it automates, and recording a performance trace is one of the ways it helps diagnose bottlenecks.